An operations developer is building a Model Context Protocol (MCP) server that shares sales reports, but it can't produce a report until it knows which region is wanted. Her workaround is to fail the request with a message asking the user to start over.

The MCP 2026-07-28 specification offers a cleaner route. A server MAY answer `resources/read`, the request that retrieves a resource's contents, with an `InputRequiredResult`. That result signals that additional input is needed before the resource can be read, and it follows the multi round-trip requests mechanism.

The client then retries the `resources/read` request with `inputResponses` in the request parameters. If the server provided `requestState`, the client includes that in the parameters too. Her server can use the supplied input on the retry and return the report.